**The `topic` field of a `relevance` object**

`topic` is an optional string in the `relevance` object of a Claude Code plugin's `marketplace.json` entry. It supplies the phrase in "Working with *topic*?", the question in the spinner tip that suggests installing the plugin. The maximum length is 64 characters. When omitted, it defaults to the plugin name with each hyphen segment capitalized. It is often a product name such as `Terraform`; use a domain such as `design` when the plugin name doesn't sound natural as a topic.

```json
"relevance": { "topic": "Terraform", "signals": { "cli": ["terraform"] } }
```